**Q: I maintain a hand-written table of token limits for each Claude model in my app, and it keeps going stale. Is there a way to look this up from code?**

Yes, the Models API on Claude Platform exists for this. It lets you query model capabilities and token limits programmatically. Call the List Models endpoint, which appears in the API reference as the `models/list` method.

For every available model, the response carries `max_input_tokens` and `max_tokens` for the token limits, plus a `capabilities` object. That object reports things such as which thinking settings and tools the model accepts. Read those fields in place of your table. The API reference lists the endpoint's parameters and full response.